`morning-plant-pulse`, a skill in the Claude for Manufacturing plugin, treats a lockout line as an instruction and not as a status. On the page and in any summary or message, it tells Claude to write "lock it out." Claude never writes "it is locked out" or "keep it locked out" unless a person or a record says that the machine is locked out. Even in that case, the lockout lines stay on the page.